**Q: What criteria did Presien use when picking a model?**

A: Two things mattered most. The first was reasoning quality across complex, multi-source data. The second was reliability in multi-step agentic workflows, specifically workflows the Presien team could trust and could explain to enterprise customers. Presien, a physical AI company that detects hazards on heavy machinery in construction and mining, tested against real worksite data and selected Claude for /loop, its agentic intelligence platform. In that testing, Claude reasoned across video, events, telemetry and policy documents, according to Anthropic's case study on the company.